**Q: Is Lectern an Anthropic product? It came up when I was reading about Claude Code training.**

No. Lectern was built internally by Blank Metal, an AI-native engineering firm, as a real-time live training companion for running Claude Code and Claude Cowork sessions. The presenter controls a shared session, and participants can either follow along in real time or navigate the material at their own pace. Elli Rader, Blank Metal's Chief Revenue Officer, said most people run Lectern side by side with their terminal so that they can implement immediately instead of just watching a demo. She called it a big part of how the firm scaled its training.